Research Only Mode is the shorter of the two modes in the clinical-trial-protocol-skill from Anthropic's anthropics/healthcare repository. It has two steps. Step 0, Initialize Intervention, collects information about the device or drug. Step 1, Research Similar Protocols, finds similar trials, FDA guidance and published protocols. The deliverable at the end is a comprehensive research summary provided as a formatted .md artifact.